Stripping reasoning from recent turns is unnecessary when a summary replaces the older part of a conversation. Say an agent completes two more exchanges between requesting a summary and receiving it: both are sent after the summary as they are, with their `thinking` blocks, and the Claude API still verifies that thinking under preserved thinking. The feature behind this is on-demand compaction (beta `compact-2026-09-04`). Verification depends on a model able to read the thinking, on compaction having run on models with preserved thinking, on the compaction request's `system` and `tools` being retained, and on already-sent messages going unedited.